Two labels for one fault appear in the bug ticket of a concert-ticketing chatbot on Claude Mythos 5.2. A local script names one cause, the Claude API's response names another, and the developers disagree over which to record.

The chatbot is being audited for preserved thinking, which invalidates Claude Mythos 5.2's replayed `thinking` blocks when earlier content is edited. The local script, `prefix_diff.py`, prints verdicts such as:

```text
kind=system_changed; pattern=system_rerendered; sections=system; changed_validated=system.0
```

The wording is borrowed from the API, which makes it look official, but the `pattern` value is only the script's guess. Where it differs from the API's own response header, the header is the authority, so the ticket should carry the API's label. The script's attribution line, naming the site and the first changed character, still helps in locating the responsible code.